Promoting a member to admin, inviting a new admin, or changing or removing one from an automated job narrows the choice of credentials in the Claude Admin API. A federation rule's access token is ruled out for these requests. An API key qualifies only under an exception, and a personal or service account key qualifies only when its linked account is an admin too. Weigh the risk first, because whoever finds a leaked key could then manage admins as well. An admin grants the exception by turning on **Allow API keys to perform sensitive actions** in the Claude Console.